A `user.message` asking the agent to continue its runs is how dynamic workflow runs are resumed after a `user.interrupt` in Claude Managed Agents (beta). The runs might be waiting for exactly this message, so a client that wants the work to go on should send it. If the session is `idle` with `budget_reached`, raise or remove the budget beforehand.